Outside counsel learns that a case has been transferred to another court after the privilege log was already reviewed. Do the earlier calls still hold? The privilege-log-review skill in the litigation-legal plugin of Anthropic's claude-for-legal repository warns that they may not.

According to the skill, privilege scope (attorney-client and work product), waiver doctrine and log-form requirements vary materially across federal circuits and state courts. The review applies the rules for the forum specified in the config.

The skill names four situations in which its calls may not transfer: a different forum, a transferred case, multi-jurisdictional production, or a choice-of-law question on privilege. In any of them, the review should be re-run against the controlling forum. A transferred case is on that list, so counsel runs the review again under the rules of the forum that now controls.